**Gating the action instead of asking on the side**

To make a refund truly depend on a person's consent, the gate must be on the refund. A separate custom tool that asks someone for approval is not enough, since the agent continues its other work while that question is open. This holds for Claude Managed Agents sessions with async tools (tool calls made from scripts), in beta under the header `managed-agents-2026-04-01`. Two fixes work: have your code that carries out the action verify the approval, or give the tool that carries it out the `always_ask` setting.